A teacher asks Claude to put a worksheet into the course platform that Omar develops. His TypeScript tool is called with the worksheet's ID, type, and size, but no bytes. Omar has to tell Claude where to send them.

This is the first call of a file upload under the experimental MCP extension `io.modelcontextprotocol/files`. Anthropic's sample, run on `@modelcontextprotocol/server` 2.4.0, answers with an upload request. The signed `url` and `requestState`, the string that Claude returns on the second call, come from Omar's own `createTarget`:

```ts
const { url, requestState } = await createTarget(params, ctx);
return {
  resultType: "input_required",
  requestState,
  _meta: {
    "io.modelcontextprotocol/files": {
      uploads: [{ fileId: file.id, url, headers: { "Content-Type": file.mimeType }, credentials: "omit" }]
    }
  }
};
```

If the file carries inline `data`, the sample refuses it. It returns `resultType: "complete"` and `isError: true`, with the text "This tool doesn't take a file's data in the call."